# Code review: adding a Claude API summarize route

*Reviewer comments on a TypeScript pull request that uses the Anthropic SDK and `claude-sonnet-5`.*

**Blocking: API key in source.** The route file contains this line:

```typescript
const apiKey = "<the real key, pasted in>";
```

Please remove it. Keys that are hardcoded in source files are the ones that end up leaked on GitHub. Keep the Claude API key in an environment file such as `.env.local`, which stays out of version control.

**Answer to your question about where keys come from.** You asked how a teammate gets set up to run this branch. The starting point is platform.claude.com, the Claude Console, where a developer obtains an API key. If the account is new, it has a small amount of free credit for trying out the API. After that, credit is added in the Claude Console as well.

**Approved: overall structure.** The handler loads the meeting transcript from the database, passes it to Claude through `messages.create` with the system prompt (the instruction that shapes Claude's behavior) "extract insights and risks", writes the output back to the row, and sends it to the UI. That is the ordinary API call placed inside a route handler, which is the right shape for this endpoint.

**Approved: reading the reply.** This part is correct as written, with `response` being the value returned by `messages.create`:

```typescript
for (const block of response.content) {
  if (block.type === "text") {
    console.log(block.text);
  }
}
```

A reply may hold more than one kind of block, such as text, tool calls or thinking. Keep both the loop and the type check when you replace the log statement with the database write.